**Webhooks into a Claude ticket router: what's the catch?**

You need to expose a public endpoint. In this design, known as push-based integration, the support ticket system (Zendesk is one example) starts your code by sending a webhook event to your routing service, and the public endpoint is where that event arrives. The service then uses Claude to classify the ticket's intent and routes the ticket. In exchange for exposing the endpoint, you get the more web-scalable of the two integration approaches. The other approach, pull-based, has your code fetch the latest tickets on a schedule; it is easier to implement, but its pull frequency needs care.